If a channel's environment, Claude's sandbox, permits broad network access, a single Claude Tag rule may be all that stops certain requests. A block rule refuses them directly, and an allow rule limited to some methods or paths causes unmatched requests to its host to be refused. Remove either, and those requests might go through, subject to the other entries and credentials. Checking the environment's setting therefore comes before deleting a domain entry with the beta Claude Tag API, which is limited to Claude Enterprise organizations.